A reporting analyst at an events company marks every session with an empty Slack field as "never used in Slack", and refreshes a stored row only when its modified time moves. Both rules produce wrong numbers.

On a Compliance API remote session, as listed by `GET /v1/compliance/apps/sessions/remote`, the `slack` object names a Claude Tag session's Slack conversation. A null does not show that the session served none. The object is null:

- when `product_surface` is not `claude_tag`
- for every session while the list is not narrowed to the products that it serves
- where no conversation is recorded
- always on the messages endpoint, which returns transcripts

The value can also change, or become null, while the session exists, and that change alone does not move `updated_at`. She should treat null as unknown and not rely on `updated_at` to detect Slack changes.